Board game fans ask a rules-lookup site things like "Can I trade on my first turn?" The backend builds one long string, rulebook plus question, and sends it as the user message to the Claude API. The developer wants the rulebook reused across requests but has nowhere to mark where it ends.

Prompt caching handles this once the user message is split into two text blocks. A `cache_control` marker sets a breakpoint, the point up to which the prompt is cached, and only the first block gets one. In the request JSON:

```json
"messages": [{"role": "user", "content": [
  {"type": "text", "text": "<rulebook text>", "cache_control": {"type": "ephemeral"}},
  {"type": "text", "text": "Can I trade on my first turn?"}
]}]
```

The question block stays unmarked because it differs every time. If the breakpoint sat at the end of the question instead, each request would write a separate entry that no later request reads.